Kofi runs an online shop and sent Claude several hundred product-description requests as one group. He has the group's ID and an Anthropic API key, and he wants the answers from his terminal without writing a program.

The Claude API endpoint Retrieve Message Batch results does this in one curl command. A Message Batch is the group of requests he submitted, and its ID goes in the URL path:

```bash
curl https://api.anthropic.com/v1/messages/batches/$MESSAGE_BATCH_ID/results \
    -H 'anthropic-version: 2026-10-21' \
    -H "Authorization: Bearer $ANTHROPIC_API_KEY"
```

He sets `MESSAGE_BATCH_ID` and `ANTHROPIC_API_KEY` in his shell first. The response streams as a `.jsonl` file in which each line is a JSON object holding the result of a single request. Lines are not guaranteed to follow the order of the requests, so Kofi pairs each description with its product through `custom_id`, the unique ID he gave each request.